Anthropic's 2026 Agentic Coding Trends Report predicted that the gains in AI coding during 2026 would extend far beyond incremental improvements to existing tools or models. Two expectations support that prediction. Anthropic expected single agents to become coordinated teams of agents, and it said that tasks that took hours or days may be completed with minimal human intervention.